**Agent proxy rule and `ccr_agent_proxy_rule_created`**

An agent proxy rule belongs to a Claude Code agent proxy profile and decides what happens to a session's outbound requests that match it. When one is created, the Compliance API feed (`GET /v1/compliance/activities`) records a `ccr_agent_proxy_rule_created` activity. Its `rule_id` names the new rule and its `profile_id` names the profile the rule belongs to, as in this excerpt:

```json
{
  "type": "ccr_agent_proxy_rule_created",
  "rule_id": "apr_01HX...",
  "profile_id": "capp_01HX..."
}
```